**Q: Tool search failed in my Claude API call. Does its error use the same code list as the text editor errors, `file_not_found` included?**

The lists overlap but differ. In a Claude API beta Messages response (`POST /v1/messages`), a `tool_search_tool_result_error` object has an `error_code` with four possible values: `invalid_tool_input`, `unavailable`, `too_many_requests` and `execution_time_exceeded`. The value `file_not_found` belongs to `text_editor_code_execution_tool_result_error` and is not in the tool search list.

Alongside the code, the tool search error has an `error_message` that is a string or null. The error object arrives as the `content` of a `tool_search_tool_result` block, in place of a search result:

```json
{
  "type": "tool_search_tool_result",
  "tool_use_id": "<tool use id>",
  "content": {
    "type": "tool_search_tool_result_error",
    "error_code": "too_many_requests",
    "error_message": null
  }
}
```